Users in a Claude Enterprise organization can't put a spend tag on a chat or session until an Owner allows it for that tag, because the ability starts off. To make every new chat and session carry a code, the Owner goes to the tag's Tag settings and sets Chats and sessions to "Required," with the tag's allowed values set to "Predefined values only." To permit the tag without forcing a value, the Owner sets Chats and sessions to "Optional."